**My understanding is that we can have Anthropic bill us for the Claude usage inside Kilo by Anaconda instead of paying for it some other way. Correct?**

Correct, under one condition. Kilo by Anaconda supports linked billing, which is in beta. If Anthropic bills your Claude Platform organization directly, you can link that organization in Kilo by Anaconda, and from then on Anthropic bills you for the Claude usage that happens there. The direct billing relationship with Anthropic is the requirement stated for linking, so check how your Claude Platform organization is billed before you plan around it.